The `financial-statements` skill in Anthropic's finance plugin uses the placeholders `~~erp` and `~~data warehouse` for a connected ERP system or data warehouse. When either one is connected, the skill tells Claude to pull three things. The first is trial balance or income statement data for the specified period. The second is comparison period data: prior period, prior year, and budget or forecast. The third is the account hierarchy and groupings used for presentation.